Whether a Compliance API Artifact download is an archive or a lone file shows in the `Content-Disposition` header: the name is `{artifact_id}.zip` for a ZIP archive and `{artifact_id}.txt` for anything else. The check matters for Artifacts other than Claude Docs and Claude Sheets. For those, `GET /v1/compliance/apps/code/artifacts/{artifact_id}/content` returns a ZIP with a `files.json` index when the latest version has several files and the request sets `multi_file_format=zip`, while a single-file response remains possible otherwise, even with the parameter set.